Not every identity in a developer's Claude organization can charge usage to customers who have linked their own organizations. Exactly one non-human account has that ability, so the back end sends customer traffic to the Claude API as that account. Sending with a customer's own OAuth access token also qualifies, because the token counts as the same account, though it can never bill a different customer. Linked billing (beta) calls this identity the app's operator service account.